**Virtual environments, `npx`, and a Claude Code watch that won't start**

Activating a Python virtual environment stored in your checkout, or launching `claude` by way of `npx` or a package script, can leave `/ship` and `/steward` unable to start a watch, Claude's follow-up work on a pull request. The remedy is a clean launch. Anyone using a virtual environment runs `deactivate` in the shell first, and `claude` is then started directly. What these launch methods have in common is that they put a folder from inside the checkout on `PATH`.